**Can I use the Claude Tag API on my organization's plan, and is it stable yet?**

That depends on whether your organization is on Claude Enterprise. The Claude Tag API is offered to Claude Enterprise organizations only, so an organization on any other plan can't use it. As for maturity, the API is still in beta. Its beta header value is:

```text
experimental-claude-tag-2026-10-21
```

Both conditions cover operations such as removing a Slack channel from Claude Tag, which deletes that channel's settings, sessions, and memory. If you're scoping an automation project around the Claude Tag API, confirm the Enterprise plan first and record that exact header string for the beta.